**Code review: a throughput dashboard for a Claude Messages API service**

The pull request computed these two values from the token fields the Claude API reports:

```text
total_input_tokens = input_tokens
itpm_usage = cache_read_input_tokens + cache_creation_input_tokens + input_tokens
```

It also lowered `max_tokens` with the note "saves rate limit."

**Comment 1: the total is too small.** With prompt caching, `input_tokens` covers only what follows the last cache breakpoint. A 50-token question on top of a 200k-token cached document shows `input_tokens: 50`, though 200,050 tokens went in. The three-field sum is the correct total.

**Comment 2: the ITPM figure is too large.** ITPM means input tokens per minute, and the default limit ignores `cache_read_input_tokens`. Fresh input and cache writes are the parts that count. Corrected:

```text
total_input_tokens = cache_read_input_tokens + cache_creation_input_tokens + input_tokens
itpm_usage = input_tokens + cache_creation_input_tokens
```

Note that the API estimates ITPM usage when a request starts, then corrects it to the real count while the request runs.

**Comment 3: revert the `max_tokens` change.** The output tokens per minute (OTPM) limit is applied in real time to tokens the model actually generates. A larger `max_tokens` costs nothing in rate limit terms. The same holds for `maxTokens` in the Java and PHP SDKs and `MaxTokens` in C# and Go.

**Comment 4: caching is the better lever.** To push more input through the same limits, cache whatever repeats: system instructions and prompts, large context documents, tool definitions, and conversation history. The Usage page in the Claude Console (platform.claude.com/spending/api-usage) shows the cache hit rate for tuning.